On his first day, a junior analyst installs the add-on that links Claude Code to the company's Atlan catalog. He then stops, unsure how to prove who he is, since nobody gave him a key or token to paste in.

One step remains after installing the Atlan plugin: authentication. In Claude Code he runs this command:

```
/mcp
```

The command opens a browser-based login flow, and he completes the sign-in there. He was given no key because the plugin uses OAuth 2.1 authentication and requires no API keys. Once he has logged in, he can work with the data catalog through natural language prompts, for instance "List all data products in the Finance domain".